**What does each skill version entry look like?**

*Building a little table in my admin UI from the Claude API's list of skill versions. What fields can I expect per row?*

The example 200 response for List Skill Versions (`GET /v1/skills/{skill_id}/versions`) shows six fields on each item in `data`:

```json
{
  "data": [
    {
      "id": "id",
      "created_at": "2024-10-30T23:58:27.427722Z",
      "description": "description",
      "name": "name",
      "skill_id": "skill_01JAbcdefghijklmnopqrstuvw",
      "type": "skill_version"
    }
  ],
  "next_page": "next_page"
}
```

Your columns could therefore draw on `id`, `created_at`, `description`, `name`, `skill_id` and `type`. Note that `id` and `skill_id` are separate fields on each item, and that `type` has the value `"skill_version"` in that example.